**Checking fast mode before the first turn**

An app doesn't have to run a turn and wait for its result to learn whether fast mode is on. In the TypeScript Agent SDK, `SDKSystemMessage` and `SDKControlInitializeResponse` both carry the fast mode information that `SDKResultMessage` carries, which makes it readable before any turn has run. The two fields to read are `fast_mode_state`, for the current status, and `fast_mode_disabled_reason`, for why fast mode isn't available.